**Q: I'm new to meditation apps and just connected Insight Timer to Claude. What sorts of things can I actually ask for, and does the audio play in the chat?**

The Insight Timer listing in the Claude marketplace names four kinds of content you can ask Claude for: guided meditations, breathwork, ambient soundscapes, and dharma talks. For playback, the listing says you play them in Insight Timer. So the request happens in your conversation with Claude, and the listening happens in Insight Timer. A first request could be as plain as "find me a guided meditation" or "I'd like an ambient soundscape," and you would then play the result in Insight Timer.